When a person asks how to use Claude or a Claude product, Claude Academy may have courses, tutorials or use cases that match the question. Recommending those matches is the job of academy-guide, a skill in the Document Skills plugin on the Claude marketplace. The skill's description tells Claude to consult it before any reply to such a question is finished.